**The Template Population Workflow in sequence**

The pitch-deck skill in Anthropic's anthropics/financial-services repository fills an empty investment banking pitch deck template through its Template Population Workflow, which runs in five phases.

**Phase 1: extract and validate source data.** Before anything is modified, the skill has Claude copy the original template to `[filename]_backup.pptx`, since direct XML editing or unexpected errors can corrupt a file. Claude then identifies every source material, which may include Excel, CSV, PDF reports, Word documents, databases and web sources. It extracts the relevant data points, checks all numbers against the originals, converts figures to the primary unit and currency that the template uses, and notes calculations that need verification.

**Phase 2: map content to template sections.** Claude opens the template and reviews it visually before changing it. It locates all placeholder areas and content boxes, matches source data to the corresponding sections, and records data gaps or mismatches. During this phase it also identifies the placeholder guidance boxes, which are colored instruction boxes left by the person who created the task.

**Phase 3: populate slides with proper formatting.** According to the skill, those colored boxes show what to create and not how to format it. Claude deletes them and builds properly formatted content where they stood. Content goes in first, and formatting to match the template style comes afterward.

**Phase 4: validate, fix and repeat until clean.** The populated slides are checked and corrected in a feedback loop.

**Phase 5: final verification.** This last check comes before delivery.